**We upload a report to Claude's Files API for each batch job in TypeScript. When a job finishes, we no longer need the report. What call removes it?**

Pass the file's ID to `client.files.delete` and await it:

```typescript
import Anthropic from "@anthropic-ai/sdk";

const client = new Anthropic();

await client.files.delete("file_011CNha8iCJcU1wXNR6q4V8w");
```

In your job, the ID is the `id` on the object that `client.files.upload` returned. Adding this step matters because a file in the Files API stays stored until someone deletes it or until it reaches its optional expiry, which is set at upload with `expires_in_seconds`. An organization's total storage is 1 TB, and deleting is free. The method works without a beta header on `@anthropic-ai/sdk` 0.119.0 or later.